**`user` ownership: allowed and refused operations**

For a plugin with `owner.type` set to `user`, which lives in one member's personal marketplace (plugin container), the Claude Enterprise Plugins API behaves as follows:

- Reading details: allowed.
- Downloading files: allowed.
- Deleting: allowed only when the marketplace's source is `manual`, meaning its plugins are uploaded.
- Uploading a version: `403`.
- Changing the served version (the one members receive): `403`.

Only the member who owns the plugin manages its shares, which say who can use it, and picks its served version. Both are done in claude.ai.